**`source_ref` and `model_checks` when missing**

`source_ref` and `model_checks` are two fields of the claude-for-manufacturing plugin's geometry estimate whose absence `quote-build` handles differently. A feature with no `source_ref` is blocked, because an unsourced feature is an inference. A null `model_checks` only degrades, and `quote-build` says the model was not checked against a hand calculation. A populated check from the contract's worked example:

```yaml
  model_checks:
    volume: "1.687 in3 (model) vs 1.688 in3 (hand calc: block 1.875, less bore 0.147, less four corner fillets 0.040)"
```